**Q: Our data team wants a different model in their Slack channel than everyone else uses with Claude Tag. Is that possible, and which models can we pick from?**

Yes. Open the channel's page in the Claude Tag admin console and set `Model` on its General tab. That setting determines the model that new sessions start on, and the choices come from the models your organization allows for Claude Code. Workspaces have the same setting. A channel or workspace without its own value inherits its parent's, so the other channels keep what they had. The organization-wide choice lives somewhere else: it's the `Model` row on the main Claude Tag page. Claude Tag, which is Claude working in Slack channels, requires a Team or Enterprise plan.